A single wallet often holds the same native token on several chains, for example ETH on Ethereum and ETH on Arbitrum. According to `tres-asset-balance-validation`, the TRES Finance plugin skill for Claude Code that validates TRES balances against DeBank, such holdings come back from DeBank unmerged: one entry per chain, each labelled with a `chain` field such as `"eth"` or `"arb"`. The DeBank endpoint that behaves this way is `all_token_list`.